Marcus co-founded a consultancy and is an Owner on its Claude Team plan. His partner, who holds the top role in the account, is about to retire. Marcus wants a copy of the organization's data and wants to take over her position, yet he can start neither request, even though he pays invoices and changes roles without trouble.

Two permissions on Claude Team and Enterprise plans belong to the Primary Owner alone: requesting data exports and requesting Primary Ownership transfers. Owners, Admins and Users cannot make either request.

His partner, as Primary Owner, therefore has to request the export and the transfer herself, and Marcus should arrange both with her before she leaves. An organization can have only one Primary Owner, so he cannot be added as a second one alongside her.